**We run photos through a captioning service first, then send Claude the caption. Is that step still needed?** *I assumed the Messages API took strings and nothing else.*

You can drop it. The Claude Messages API accepts images as well as text, and Claude reads both. One user message can hold the picture together with your written question about it, so Claude answers from the image itself instead of from a secondhand description.

```python
import anthropic

message = anthropic.Anthropic().messages.create(
    model="claude-opus-5-6",
    max_tokens=1024,
    messages=[{
        "role": "user",
        "content": [
            {"type": "image", "source": {"type": "url", "url": "https://platform.claude.com/docs/images/vision-example.jpg"}},
            {"type": "text", "text": "How many birds are in the sky?"},
        ],
    }],
)
print(message)
```

This Python SDK call passes the image by URL. The `base64` and `file` source types are the other two ways to supply it.